**I thought Common Room's `Me` object only returned profile details like my name and title. Does Claude have to get my segments some other way?**

No, the segments come with it. Besides the user profile, the `Me` object, which represents the currently authenticated Common Room user, returns a list of all segments that belong to that user. Each entry in the list carries the segment's name and its segment ID. The Common Room plugin's `Me` context guide says this list corresponds to the "My Segments" tab in the Common Room product. What Claude receives from `Me` therefore matches the tab you already see when working in Common Room yourself.